# Reply to the network team: what must pass through our proxy?

You asked what changes when a proxy or model gateway sits between our self-hosted Claude Managed Agents server and the model. The answer depends on `inference.provider`.

**Proxy in front of `anthropic`.** We name the proxy in `ANTHROPIC_BASE_URL`. Expect calls to carry a `fallbacks` field and the header `anthropic-beta: server-side-fallback-2026-07-01`, because `inference.model_fallback` asks for server-side fallback by default on this provider only. If your proxy rejects them with a `400` or a `422`, the server repeats the call with both left out.

**Proxy in front of `foundry`.** The server normally builds `https://<resource>.services.ai.azure.com/anthropic` from `inference.foundry.resource`. We would replace that setting with `inference.foundry.base_url`, pointing at your proxy. Please give us a URL that ends in `/anthropic`. We can't keep both settings.

**Model gateway (`gateway`).** Here `inference.thinking_binding` defaults to `false`, whereas its general default is `true`. Tell us whether the gateway forwards the `thinking.block_binding` field and the `thinking-binding-controls-2026-08-01` beta. If it does and it uses `format: anthropic-messages`, we'll turn the setting on. If turns later fail because a gateway or provider refuses the field or the beta, we'll turn it off. Some refusals never fail a turn, since the server resends those calls without the field and the beta.

**The field you must accept.** On `anthropic`, `foundry`, and `gateway` with `format: anthropic-messages`, every call includes `metadata.user_id`. Its value is whatever we set in `inference.metadata.user_id`, shown in the startup log, or `cma-server` when we set nothing. We have no switch to remove it. If your proxy rejects it, all model calls fail.